A hospital network's desktop administrator, Tobias, has two messages for staff who use Claude Desktop on third-party (3P). One is a standing help-desk notice that should sit where everyone sees it. The other announces a training session, and people should be able to dismiss it once read. He starts drafting a script for the status line, the single line of organization text that an installed program prints above the message box.

Neither message calls for the status line. For a notice across the top of the app window, with no program to install, Tobias sets the `banner` key. For a message that each user can close, shown on the start screen or in a dialog, he sets the `organizationAnnouncement` key. The status line, turned on with `sessionStatusLine`, fits text that comes from a program he installs, such as budget used.